How recent Claude's training data is depends on which model is answering. The data behind Claude Opus 3 stops at August 2023, and the data behind Claude Opus 5 reaches May 2026. This end date, set per model, is called the knowledge cutoff. Anthropic's constant updating of Claude's data does not remove it, because each model has one, and questions about anything later may get inaccurate answers.